**Q: My understanding was that once Claude declines a request, that's the end of it and the user gets nothing. True?**

That isn't the only outcome. On Claude Platform, a different model, called a fallback model, can take over a request that the first model refused. Anthropic's fallback models reference says which models can take over, so consult it before choosing one.

This Python SDK client sends a refused Claude Opus 5.5 fast mode request to Claude Opus 4.8 at standard speed, because `None` removes `speed` from the retry:

```python
from anthropic import Anthropic, BetaRefusalFallbackMiddleware

client = Anthropic(
    middleware=[
        BetaRefusalFallbackMiddleware([{"model": "claude-opus-4-8", "speed": None}]),
    ],
)

response = client.beta.messages.create(
    model="claude-opus-5-5",
    max_tokens=1024,
    speed="fast",
    messages=[{"role": "user", "content": "How do I prevent buffer overflows in C?"}],
)
print("Served by", response.model)
```